Finding the official price of a Claude model on a cloud starts with asking who sends the invoice. If the cloud provider does, its own pricing page is the place to look: aws.amazon.com/bedrock/pricing/ for Amazon Bedrock, and cloud.google.com/vertex-ai/generative-ai/pricing#claude-models for Claude Models on Google Cloud (Google managed). Those two are called partner-operated platforms. AWS appears on both sides of the divide, because Claude Platform on AWS is Anthropic-operated and billed through a marketplace, as is Claude in Microsoft Foundry.